A freelance developer has a prototype agent that disappointed on its first runs, and he wonders whether experienced teams hit the same early trouble and which choices ended up mattering most for them.

According to Anthropic's description, the webinar "Building Agents with Claude Opus 4.8: Live Demos with Letta and Browserbase" addresses those questions directly. The speakers cover what makes Claude Opus 4.8 uniquely capable for Letta's and Browserbase's use cases, what surprised the teams, what did not work at first, and the design decisions that unlocked the most value from the model. The session also includes a Q&A with practitioners: the two product builders, Charles Packer of Letta and Shrey Pandya of Browserbase, and an Anthropic team member, Omeed Mariani. The webinar is available on demand.